**A sub-analysis that calls for the lead's full capability**

Some delegated pieces are not bulk reading. In a two-tier research setup on Claude Managed Agents (beta), a worker on `claude-haiku-5-5` handles searching and reading, while a lead on `claude-opus-5-6` retains planning, verification and the final synthesis. Now and then a large sub-analysis is worth its own thread yet requires everything the lead can do. Only for that case does the lead spawn a copy of itself, which shares its model, prompt and tools but cannot delegate onward. The roster entry that makes the copy available is `{"type": "self"}`, listed beside the worker's ID.